**Team conventions for long Claude sessions**

These rules apply to any of our Claude Messages API integrations that run many turns and depend on prompt caching, meaning the reuse of a cached prompt prefix across requests. "Effort" refers to the level of token spending requested from Claude.

1. **Fix top-level effort per conversation.** Record the `output_config.effort` value when a session opens and send that same value on each later request. Varying it risks invalidating some or all of the prompt cache.

2. **Vary effort only through per-message effort.** This mechanism introduces a new level by way of a `system` message inside the `messages` array and leaves the cache intact. Check model support first. Claude Sonnet 5.5 has it on supported platforms, provided the request uses adaptive thinking rather than `thinking: {"type": "between_tools"}`, under which a per-message change to a different level returns a 400 error.

3. **Without per-message support, decide once.** When the model lacks the feature, select the level at the start of the session with the whole session in view, and leave it unchanged to the end.

4. **Consider a task budget for long agentic work.** Task budgets are a separate Claude Platform feature. The developer gives Claude a token budget that covers the full agentic loop, and the model uses it to self-regulate over a lengthy task. The budget is advisory, so reviewers should not describe it as an enforced cap.

Pull requests that compute top-level effort per turn in a cached conversation are sent back under rule 1.